**SAP Fiori MCP Server for Claude: nine tools, right? Which ones?**

Yes, nine. The SAP Fiori MCP Server, the Claude marketplace connector for generating and adapting SAP Fiori elements applications with AI coding assistants, lists these tools:

- `search_docs`
- `list_fiori_apps`
- `list_sap_systems`
- `download_odata_service_metadata`
- `generate_fiori_app_odata`
- `generate_fiori_app_cap`
- `list_functionality`
- `get_functionality_details`
- `execute_functionality`

Going by their names, three start with `list_`, two start with `generate_fiori_app_`, and three share the word "functionality": `list_functionality`, `get_functionality_details` and `execute_functionality`. The remaining two tools are `search_docs` and `download_odata_service_metadata`.